**Our deploy scripts read everything from a `.env` file. Fine to drop the environment key for our self-hosted Claude Managed Agents worker in there too?**

Keep it out of that file. `ANTHROPIC_ENVIRONMENT_KEY`, the environment service key, lets its holder poll your environment's work queue and submit results to sessions, so it belongs in a secrets manager. Environment files and sandbox images are the two places it shouldn't go. Rotating the key is also on your side of the line in this beta feature: replace it right away if you suspect it was exposed. Anthropic can detect unusual usage patterns but can't know that the key was compromised. Revocation is checked on every request, so a revoked key stops working at the worker's next call.